**`|| true` on injected commands in Claude Code skills**

Appending `|| true` keeps an injected command from aborting a Claude Code skill when the command is expected to exit non-zero. Injected commands are the `` !`<command>` `` placeholders that run before Claude receives the skill. The suffix applies with the default `bash` shell, to commands outside the carveout that already tolerates exit code 1 from search and comparison commands. A check script that exits 1 on finding problems is one case:

```markdown
- Check results: !`${CLAUDE_SKILL_DIR}/check.sh || true`
```

`${CLAUDE_SKILL_DIR}` makes the path resolve the same way every time.